`computer-use-2025-11-24` is the beta value that enables the earlier `computer_20251124` computer use tool. On Amazon Bedrock, Claude Fable 5.2 and Claude Mythos 5.2 both still accept that tool. With Bedrock's InvokeModel API, the value goes in the `anthropic_beta` array of the request body, as in this fragment:

```json
{"anthropic_beta": ["computer-use-2025-11-24"]}
```

The exception is specific to Amazon Bedrock. On any other platform, these two models answer a `computer_20251124` declaration with a 400 `invalid_request_error`.